Yusuke Kaji, Rakuten's General Manager of AI for Business, said in a Q&A with Anthropic about Claude Managed Agents that his colleagues managed teams of agents "the way a strong leader guides a team." One colleague regularly spawned multiple agents in parallel, one for market research and another for analyzing data. At the same time, that person reviewed outputs generated overnight by long-running agents, shared concrete feedback in real time and coordinated the results into a final deck.